Priya, a backend developer, hands a long database migration to a subagent in Claude Code and expects a checklist of steps to appear. Nothing is ever added to the task list. A subagent is a helper that Claude spawns with its own context window, and it has the task-tracking tools only when the main session has them. Those tools are `TaskCreate`, `TaskGet`, `TaskUpdate` and `TaskList`, or `TodoWrite` when `CLAUDE_CODE_ENABLE_TASKS=0` is set. An in-process agent team teammate likewise has them when the session does.

The fix therefore belongs in Priya's own session. Claude Code provides the tools by default with Opus 4.7, Sonnet 4.6, Haiku 4.5 or an earlier model, and in background or cloud sessions on any model. In other cases they stay off until she opts in, for example when she starts the session:

```bash
CLAUDE_CODE_ENABLE_TODO_TOOLS=1 claude
```